**Q: I assume I have to supply the exact run ID before the TestDino testdino-runs skill can look at a test run. Is that so?**

No. The testdino-runs skill, which belongs to the TestDino plugin in the GitHub repository anthropics/claude-plugins-community, covers the case where you lack it. It instructs Claude to use the `list_testruns` tool first whenever the user does not already know the exact run ID or counter.

In the skill's preferred flow, `list_testruns` is the step that finds the relevant run, and `get_run_details` follows it to examine one specific run. A request such as "show failed runs on a branch," which the skill lists as a good fit, names no run ID at all. If the `projectId` is also unknown, the `health` tool comes even earlier.